**Three admin questions with one answer**

Why is Claude acting this way in a particular Slack channel? Which places have access to a sensitive system attached? How is Claude configured across all channels, for a report that has to cover each one? An admin in a Claude Enterprise organization answers any of these by auditing Claude Tag settings. The audit runs through the beta Claude Tag API, which reports effective channel settings, their origins, and the attachments of Bundles (named sets of access).